**Briefing: The Playground Plugin**

**What it is.** Playground is a plugin with a listing in the Claude marketplace (claude.com/marketplace/plugins/playground). Its output is an interactive HTML playground, meaning a self-contained single-file explorer that combines visual controls, a live preview panel and a natural-language prompt output. A one-click copy button accompanies the prompt.

**How it is delivered.** A playground is one HTML file and nothing more. Because the CSS and JavaScript are all inline, the file has no external dependencies.

**What it covers.** Six templates are built in. Their names are Design Playground, Data Explorer, Concept Map, Document Critique, Diff Review and Code Map.

**Templates for learning and for decisions.** Concept Map is intended for knowledge mapping and educational tools, and one of the listing's example prompts, "make an interactive concept map for machine learning fundamentals", asks for that kind of tool. Document Critique is intended for review workflows, and it is the template described as having approve/reject actions.

**The remaining four.** Design Playground explores visual components such as buttons, cards and typography. Data Explorer constructs SQL queries, API calls and regex patterns. Diff Review supports line-by-line code review, while Code Map visualizes the relationships within a codebase and its data flow.